**Text Editor tool vs. Memory tool on Claude Platform: same idea or different?**

They share one trait: both are driven by commands. Whichever you implement, you start by learning that tool's set of commands.

What surrounds the commands differs. The Text Editor tool has a schema, and it comes with a reference implementation that you can work from when writing your own. The Memory tool uses a directory structure, and it has implementation patterns to follow. They are two separate tools, so learn each on its own terms: commands, schema and reference implementation for Text Editor, and commands, directory structure and implementation patterns for Memory.